**Q: A friend's team trimmed their Claude prompts and told me how much time it saved them. Can I plan on the same gain for my support bot?**

Take the direction from their result, not the size. General expectations about any Claude API latency lever tell you which way the wait should move; for example, fewer uncached input tokens mean less time before the first token arrives. They don't tell you how many seconds you will get.

The seconds depend on five things: the model, the workload, traffic load, time of day and the network. Your bot may differ from their app on any of these, so their figure doesn't transfer. Time the change on your own workload to learn its size.